The confidence threshold in the ap-processor skill, part of Anthropic's small-business plugin, decides which vendor bills Claude codes to an account without asking. Two conditions must both hold: the vendor's history agrees across at least three prior bills, and nothing on the current bill contradicts it. Any bill that falls short goes on a "needs your call" list for the owner, along with a proposed code and one line of reasoning.